**Stopping unreviewed skills from reaching the whole organization**

If skills and plugins from users are appearing in a Claude Team or Enterprise organization's library with no review, and all members can get them, the organization's **Publishing** setting is on "Open." That value sends each published item straight to the library. To put an owner's check in front of every skill and plugin before it is published, change Publishing to "Requires review."